A treasurer at a nonprofit has one firm question before connecting the organization's spending data to Claude: could money leave the account this way? The nonprofit uses Pliant, a corporate card and spend management platform. The security statement in Pliant's Claude marketplace listing answers directly: "The connector cannot transfer money or initiate payments." Reading further, the treasurer notices two entries in the tool list that sound related to payments, `create_transfer_draft` and `create_beneficiary`. Both are listed, by name only, on the same page as that statement. So the accurate summary for her board has two parts: the Pliant connector for Claude includes those two tools, and according to the listing it still cannot transfer money or initiate payments.